Three kinds of Zeeg work each have their own skill in Claude: improving AI phone agents is covered by `agent-tuning`, managing meetings by `booking-operations`, and cleaning up CRM records by `crm-hygiene`. These three skills ship together with the Zeeg connector as the contents of the Zeeg plugin, which is listed in the Claude marketplace.